**Does the workshop agent have to use LaTeX to produce the postmortem PDF?**

No, LaTeX is only one option. According to the postmortem-report skill in Anthropic's "Ship Your First Managed Agent" workshop, the agent's sandbox has Python with matplotlib and pandas installed, and pandoc and LaTeX are available as well. The skill points out that `matplotlib.backends.backend_pdf.PdfPages` writes multi-page PDFs, so the report can be produced from Python. It doesn't mandate any of these tools. Its instruction is "Use whichever you can do fastest."